A historian has digitized boxes of ship captains' letters and wonders how many she can hand to Claude in one go. Her current method is guessing from page counts.

Claude Sonnet 5.5 has a maximum prompt length of 1,000,000 tokens. The figure appeared in the Claude Cookbook's extended thinking example: an oversized Messages API request using `thinking={"type": "adaptive"}` and `max_tokens=20000` was refused with the 400 error `prompt is too long: 1800065 tokens > 1000000 maximum`.

She can measure a batch first with token counting in the Python SDK:

```python
import anthropic

client = anthropic.Anthropic()
messages = [{"role": "user", "content": "Text of the letters goes here."}]
result = client.messages.count_tokens(model="claude-sonnet-5-5", messages=messages)
print(result.input_tokens)
```

Some room has to remain for output. Input tokens plus `max_tokens` must fit in the context window, and thinking tokens (Claude's reasoning before its answer) count towards both `max_tokens` and that window.